**Does a quiet feed mean our posture is unchanged?**

*We just turned the Compliance API back on after a break. No Security posture events in the Activity Feed for that period. Will they backfill, or can I conclude nothing happened?*

Neither. The feed never adds activities later for changes made while the Compliance API was off, nor for changes from before it began recording these activities for your organization. In rare cases it also misses a change of any kind. A missing `org_security_control_attestation_updated` activity is therefore no evidence that an attestation stayed the same. For current results, use the Security posture results endpoint. When you reconcile the two, allow for mismatches: that endpoint can omit a control that an activity names.